`prompts/get` is the JSON-RPC request that a Model Context Protocol (MCP) client sends after a user picks a prompt and fills in its arguments. Its `params` contain the prompt `name`, an `arguments` object and `_meta`. Every argument value is a string, including numeric ones such as `budget` and `travelers`. This request uses protocol version 2026-07-28:

```json
{
  "jsonrpc": "2.0",
  "id": 4,
  "method": "prompts/get",
  "params": {
    "name": "plan-vacation",
    "arguments": {
      "origin": "New York",
      "destination": "Barcelona",
      "departureDate": "2027-06-15",
      "returnDate": "2027-06-22",
      "budget": "3000",
      "travelers": "2"
    },
    "_meta": {
      "io.modelcontextprotocol/protocolVersion": "2026-07-28",
      "io.modelcontextprotocol/clientInfo": {
        "name": "example-client",
        "version": "1.0.0"
      },
      "io.modelcontextprotocol/clientCapabilities": { "elicitation": {} }
    }
  }
}
```